**Q: I removed only the thinking block that the Claude API's signature error named, and left the rest. Was that enough?**

No. For the 400 `Invalid signature in thinking block ... bound to a different conversation`, which models such as Claude Opus 5.6 and Claude Fable 5.2 return when edited history is replayed, the strip-and-retry recovery removes the named block and every thinking block after it. Text and tool calls stay in the history.

You must strip more in two cases. If the history holds `role: "system"` messages, or two messages of the same role in a row, remove every thinking block, including those before the named one. Then resend the request. This is a one-time recovery, so afterward stop editing earlier turns and keep the transcript append-only.